**What comes back after a memory is updated**

Ten fields are returned with status 200 when a memory in a Claude API memory store (beta) is updated. Three are identifiers: `id`, `memory_store_id` and `memory_version_id`. Two are timestamps: `created_at` and `updated_at`. Three concern the text: `content`, `content_sha256` and `content_size_bytes`, with `content` set to `null` under the default `view=basic`. The remaining two are `path` and `type`, the latter with the value `"memory"`. Together they form the memory object returned by Update a Memory.